Two engineers at a podcast hosting service disagree about credentials for linking Claude to private analytics tools. One wants to paste in fixed secrets; the other wants them issued on demand.

MCP tunnels on Claude Platform, a research preview on the Claude API for private Model Context Protocol (MCP) servers, support both ways for the tunnel stack to authenticate to the Tunnels API.

**Programmatic access** is the recommended one. Through Workload Identity Federation, the stack mints short-lived API tokens from the company's identity provider, fetches the tunnel token, then generates a certificate authority (CA) certificate and registers it automatically.

**Manual** setup uses static credentials: the tunnel token copied from the Claude Console, plus a server certificate signed by a CA that the team registers there.

The service already has an identity provider, so it picks programmatic access and sets up federation when creating the tunnel.